**Small omissions that disqualify an in-house CA for a tunnel**

`CA:TRUE` alone is not enough: the `BasicConstraints` extension must also be marked critical. A missing `SubjectKeyIdentifier`, a `KeyUsage` without `keyCertSign`, or dates outside the validity period fall short as well. So does a file over 8 kB, one holding several certificates, or one that is not PEM-encoded. Keys start at RSA 2048-bit or ECDSA P-256, and signatures at SHA-256. These are the CA certificate requirements of MCP tunnels on Claude Platform (research preview), relevant when certificates come from your own PKI instead of the setup component.